`ListRootsRequest`, `ListRootsResult` and `Root` are the three Model Context Protocol (MCP) types behind the `roots/list` method: the server's request, the client's result, and a single directory or file that the server can operate on. All three were deprecated as of protocol version 2026-07-28 under SEP-2577. They have not been removed, and they remain in the specification for at least twelve months.